A user of Anthropic's Corporate Counsel plugin who asks "what filings are due" or mentions "good standing" is using wording tied to one particular skill. The same holds for "annual reports due", "entity health", "filing deadlines", "entity tracker" and "entity compliance". All seven phrases are the stated cues for entity-compliance, the filing-deadline tracker in the corporate-legal plugin of the anthropics/claude-for-legal repository.